**Q: I assumed skills and plugins get scanned for security problems before our members use them. We run Claude Code and Cowork under the HIPAA configuration, so can I skip checking them myself?**

You shouldn't skip it. Security scanning for skills and plugins isn't available while the HIPAA configuration is applied to Claude Code (local mode) and Cowork (local mode) on a HIPAA-ready Claude Enterprise plan. That configuration is the one a Primary Owner applies so that both products are covered under Anthropic's Business Associate Agreement (BAA). With no scan running, the check falls to your organization: review every skill and every plugin before you provide it to members.